**Roles tag in the Zoom Contact Center API**

The Roles tag of the Zoom Contact Center API contains 10 operations, according to the reference in the partner-built Zoom plugin (anthropics/knowledge-work-plugins). Five of them handle roles themselves on two paths. The collection path lists and creates roles, while the path with `{roleId}` reads, updates or deletes a single role.

```
GET    /contact_center/roles            listRoles
POST   /contact_center/roles            createRole
GET    /contact_center/roles/{roleId}   getRole
PATCH  /contact_center/roles/{roleId}   updateRole
DELETE /contact_center/roles/{roleId}   deleteRole
```